An agent prompt may carry a rule that forces status messages at fixed intervals, for example:

```text
After every 3 tool calls, summarize progress
```

Scaffolding of this kind makes a model report to the user while a long task is underway. It is worth trying the agent without it on Claude Opus 4.8, because that model supplies better and more regular updates to the user across long agentic traces.